A computational biologist spends an hour each week steering an AI through the same data-cleaning routine, one message at a time. The moment she leaves for a meeting, progress stops. She would like to pass along the entire job, but she does not know how she would verify what came back.

This limit belongs to chat itself: the user directs every step, so the AI saves time only while the user is there. "Learn to work agentically," a section of AI Fluency for Scientists on Claude Academy (a course in beta), shows how to hand over a whole workflow and how to know whether the result can be trusted. By its end she will have a tested skill that does part of her work the way she would, and an agent that reports on her field every week.